**To detect Claude API timeouts, is matching on status 504 enough?**

You'd miss some. HTTP 504 with the type `timeout_error` does mean that a request timed out while processing. The Claude API also attaches `timeout_error` to other status codes, though. One example is a 500, returned when a request reaches the server's time limit before the response starts. Match on the `type` value inside the response's `error` object rather than on the status alone.

If the timeouts come from long-running Messages API requests, switch those calls to the streaming Messages API. Be aware that in a stream an error can arrive after the 200 response, and the SDK doesn't retry it.